**Q: I'm new to Anthropic's Small Business plugin. Is there anything in it that spells out the common ways bill processing goes wrong?**

Yes. The plugin lives in the anthropics/knowledge-work-plugins GitHub repository, and its ap-processor skill, which handles accounts payable (the bills a business owes its vendors), includes a reference file called gotchas.md. The file lists failure modes that pay a bill twice, pay the wrong bill, or quietly wreck the books. It contains eight gotchas, and each one explains why it matters and then shows a bad example and a good example. They cover illegible totals, duplicate invoices, treating approval of coding as approval to pay, auto-paying recurring bills, evenly split job costs, card charges staged as payables, silently dropped bills, and vendor records created from a bad name read.